**What `/remote-env` saves to your settings**

After you choose a cloud environment through the `/remote-env` command, Claude Code records the pick in your user settings file. If you chose an Anthropic-hosted environment with the ID `env_0123abcd`, the saved JSON has this shape:

```json
{
  "remote": {
    "defaultEnvironmentId": "env_0123abcd"
  }
}
```

The outer object is `remote`, and the ID sits one level down. Written with a dot, this nested key is the setting `remote.defaultEnvironmentId`, which determines the default environment for cloud sessions created from the CLI.